Suppose a team calls a Claude model through Claude Models on Google Cloud (Google managed), which Google runs inside Google Cloud's Agent Platform. The team wants to know how long that model has before retirement, and whether a second region carries it too. Both answers come from Google Cloud's own documentation. Retirement dates and the region-by-region model availability appear at https://docs.cloud.google.com/gemini-enterprise-agent-platform/models/partner-models/claude, on the page titled "Anthropic Claude models on Agent Platform".